**Checking retention before a production cutover**

An operations lead is writing the cutover checklist for moving a customer-support chatbot from Amazon Bedrock to Claude Platform on AWS, the Anthropic-operated platform reached through an AWS account. One line reads "data retention: assume nothing is kept, no action needed."

That assumption is unsafe. Zero Data Retention (ZDR) is opt-in on Claude Platform on AWS. It follows the first-party Claude API policy, meaning it is available on request through an Anthropic account representative.

For any production workload that depends on data-retention guarantees, two confirmations belong before the migration. The first is that ZDR is enabled for the organization. The second is that it applies to the models in use, since a ZDR arrangement might not cover every model. Covered Models, which include Claude Opus 5.6, require 30-day data retention unless the organization qualifies to use them under ZDR. The account representative can say whether it qualifies.